The `start` skill in Anthropic's productivity plugin decides whether it is facing a fresh setup by looking for `CLAUDE.md` (working memory) and `memory/` (the deep memory directory). When these don't exist, Claude begins the memory bootstrap workflow, and it does so after the dashboard step. The bootstrap is marked "First Run Only." When memory has already been initialized, running `start` just opens the dashboard.